**A teammate says a workflow run in Claude Managed Agents happens server-side in the background, so it barely adds to our token spend. True? And if I do cap it, is "500" five hundred dollars?**

Wrong on both counts. In Claude Managed Agents (beta), a dynamic workflow run executes many agents in phases, and every one of those agents uses tokens, background or not. Set a session budget whenever workflows are on. Keep in mind that they're on by default for the `multiagent_20261001` type.

The budget's amount is in cents, so "500" is $5. To limit spend further, have the `system` prompt reserve runs for tasks that need them rather than saying to always use one, or switch the feature off with `workflows: {"type": "disabled"}`.